**I assume that even with Mend AppSec MCP, our security analysts still have to open the Mend.io dashboards and assemble reports by hand before Claude can use the data. Correct?**

No, that assumption is the reverse of what the Claude marketplace listing describes. For security teams, Mend AppSec MCP provides a direct way to query Mend.io platform data through Claude, "without digging through dashboards or building manual reports." An analyst asks Claude a question about the organization's Mend.io data, such as a request to summarize critical findings, instead of first clicking through dashboards or compiling a report manually.